Priya maintains an open-source charting library and wants written rules for editing the notes her project keeps for Claude. Contributors keep adding whatever comes to mind, and she has nothing to point them to.

Those notes live in a CLAUDE.md file, and Anthropic's claude-plugins-official GitHub repository has a plugin for maintaining them: CLAUDE.md Management (`claude-md-management`). It includes the claude-md-improver skill, which audits CLAUDE.md files against the current state of the codebase. The skill's reference file, `update-guidelines.md`, covers four things: what to add, what to leave out, how to present a proposed change, and how to validate it before finalizing.

Priya can read the file at `plugins/claude-md-management/skills/claude-md-improver/references/update-guidelines.md`, and she can start the skill by asking "audit my CLAUDE.md files".